Creating, updating and managing resources "across all AWS services" is the capability that one Claude marketplace listing on claude.com claims for its server. The listing presents the server as a secure bridge that makes those operations possible for AI assistants, which manage the resources by means of AWS CLI commands. The product carrying this description is the AWS API MCP Server.